Businesses running Wix Bookings alongside Wix Stores can get a cross-sell designed on an opt-in basis through a Claude plugin. The design works from a mapping of actual order and booking events, and it leaves out bookings that were cancelled as well as sends that would be duplicates. Within WiX Stores Sales & CRO - Automations.app, the skill that does this is `wix-stores-bookings-cross-sell`.